Dr. Okafor works on the payer side and often reads dozens of pages of chart notes to find out why a provider believes a treatment is needed. Sometimes she reaches the end of a prior authorization packet and only then notices that a required document was never included.

Both problems are addressed by the Prior Auth Review sample skill for Claude. The skill first performs initial checks on the request packet, including the NPI Physician Registry, ICD-10 Lookup, CMS Coverage Database and CPT Codes, which a human reviewer is expected to verify. After those checks, it extracts clinical data to summarize the argument for medical necessity, and it confirms that all the required documentation is present. Dr. Okafor should keep in mind that this is a sample skill: she reads its README.md file before using it and customizes it for her own cases.